**Self-test: reading environment code for Claude Managed Agents (Java SDK)**

Study the snippet, in which `client` is an initialized Anthropic client, and answer each question before reading its answer.

```java
var environment = client.beta().environments().create(EnvironmentCreateParams.builder()
    .name("my-dev-env")
    .config(BetaCloudConfigParams.builder()
        .networking(BetaLimitedNetworkParams.builder()
            .allowPackageManagers(true)
            .allowMcpServers(true)
            .build())
        .build())
    .build());
```

**1. What does the snippet create?**
It creates a Managed Agents cloud environment named `my-dev-env` with limited networking. `BetaCloudConfigParams` makes it a cloud configuration, and `BetaLimitedNetworkParams` describes the limited network, with package managers and MCP servers both allowed.

**2. Why does `.build()` appear three times?**
Three builders are nested. The network parameters go into `.networking(...)` of the cloud configuration, and the cloud configuration goes into `.config(...)` of `EnvironmentCreateParams`. Each builder is closed with its own `.build()`.

**3. The imports are missing. Which package supplies the three classes?**
All of them come from `com.anthropic.models.beta.environments`. That includes `EnvironmentCreateParams`, even though its name has no `Beta` prefix.

**4. How is the new environment's identifier read, and how can it be recognized in a log?**
The returned object provides it through `environment.id()`. The value starts with `env_`.

**5. Why does the call chain include `beta()`?**
The Java SDK places Managed Agents in its beta namespace. Environments are reached with `client.beta().environments()`, and the neighboring resources are `client.beta().agents()` and `client.beta().sessions()`.